A transit agency's timetabling agent on the Claude API works route by route, and its code shortens old ridership query results a little more before each request. The model in use does not run the preserved-thinking check, the test that on some models invalidates later thinking blocks after a client-side history edit, so trimming is allowed. The schedule is what costs money.

Changing earlier messages on every turn produces a new prompt-cache miss on every turn. The better pattern is client-side pruning at natural boundaries: when a route is finished, collapse its bulky tool results to one-line extracts, then keep the message array byte-identical until the next prune. Each prune then costs one cold cache miss.

If the agency later moves to a model that runs the check (the Preserved thinking page names them), this prune invalidates every later thinking block and needs rethinking.